**How do I actually ship a new release of a plugin in my Claude Code marketplace?**

Change the plugin's `version`. Claude Code works out a version for each plugin and compares it with the copy a user already has, and it hands over a new copy only when the two differ. When computing that value, it looks in the plugin's `plugin.json` first and falls back to the plugin's entry in the marketplace catalog (`marketplace.json`). One exception to keep in mind: a plugin that users load in place from a marketplace added from a local path ignores `version` and loads your current files each time a session starts.